A test automation engineer has just added Java support to Claude Code and is hunting for the command that switches it on. She asks a teammate whether she must start something by hand each morning before editing her Java test classes.

With the Java LSP (Eclipse JDT.LS) plugin, no manual start is needed. Once the plugin is installed, the Java language server, which is the Eclipse JDT Language Server, activates automatically when working with `.java` files. Claude Code then uses the server for intelligent code suggestions, error diagnostics, and refactoring operations as she works on Java projects. Her part is to install the plugin from the Claude marketplace, meet its requirements of Java 17+ (JDK) and the `jdtls` binary, and carry on with her `.java` files in Claude Code.